A concert promoter's developer adds a "Buy tickets" button and a venue link to an event card shown in chat. Neither opens a new tab, although both work when the page is loaded on its own.

In an MCP app widget, `window.open()` and `<a target="_blank">` do nothing because the iframe sandbox lacks `allow-popups`. The `build-mcp-app` skill in the mcp-server-dev plugin (anthropics/claude-plugins-official) says to use `app.openLink({url})`, which has the host open the URL in a new browser tab and is required for any outbound navigation. The button calls it directly:

```js
await app.openLink({ url: "https://example.com/cart" });
```

For the anchor, the developer intercepts the click, calls `preventDefault()`, then calls `app.openLink`:

```js
card.querySelector("a").addEventListener("click", (e) => {
  e.preventDefault();
  app.openLink({ url: e.currentTarget.href });
});
```